**How do I tell "feature not enabled" from "bad profile ID" by status code?**

*My error handler for Verification Portal enrollment links expects a 403 when our organization lacks the feature. Is that correct?*

It isn't. When creating enrollment links isn't enabled for your organization, `POST /v1/user_profiles/{id}/action_urls` on the Claude API returns `404`. A user profile ID that the API can't find produces a `404` as well, so the status alone won't tell you which case you hit.

Start with the ID in the path and confirm that it belongs to an existing user profile. If the ID is right and the `404` persists, consider that link creation may not be enabled for your organization.